Aggregate benchmark numbers can conceal problems in a skill test. An assertion may pass whether or not the skill is used, making it non-discriminating. An eval may show high variance and so be possibly flaky, and there may be tradeoffs involving time and tokens. To bring such patterns out, Claude reads through the benchmark data, guided by the "Analyzing Benchmark Results" part of `agents/analyzer.md`. Anthropic's skill-creator skill, in the claude-plugins-official repository, calls this step the analyst pass.